**Q: I ship an open-source tool that strangers run with their own Claude API keys. A user asked me to make Mythos the default. Any catch?**

There is one. "Mythos" and "mythos 5.2" both mean Claude Mythos 5.2, model ID `claude-mythos-5-2`, and only verified organizations can use it. You can't assume that everyone who installs your tool belongs to one. For any organization that isn't verified, the model to use in its place is Claude Fable 5.2, `claude-fable-5-2`. A sensible design makes Fable 5.2 the default and lets verified users opt in:

```python
def pick_model(org_is_verified: bool) -> str:
    return "claude-mythos-5-2" if org_is_verified else "claude-fable-5-2"
```

Here `org_is_verified` is a setting in your own tool that the user supplies. It is not an SDK field.